A screenshot of 2,000 by 1,500 pixels exceeds the 1,568 pixel long-edge limit that Claude Haiku 4.5 and earlier Haiku models apply, and those models also downscale anything above 1,568 visual tokens. Claude Haiku 5.5 allows more, downscaling only past 2,576 pixels on the long edge or 4,784 visual tokens. That screenshot ends up using about 2.5 times as many visual tokens on Claude Haiku 5.5 as on Claude Haiku 4.5. The older limits belong to the standard tier, and the newer ones to the high-resolution image tier.